Outcomes is one of the extensions suggested for the Sentry autofix quickstart in anthropics/claude-quickstarts, which opens pull requests for production errors through Claude Managed Agents. With it, the host kicks off the session using `user.define_outcome` and a rubric instead of `user.message`. A grader then sends weak fixes back for another iteration. The quickstart's CLAUDE.md suggests three rubric criteria: the new test fails before the fix, the whole suite passes after it, and the diff touches only what the root cause needs.